# A Glossary of Managed Agents Setup Artifacts

Claude Managed Agents hosts the agent loop and runs the agent's tools in a sandbox. With the `ant` CLI (2.18.0 or later), setup produces these artifacts.

**Agent file.** `agents/<name>.md`. Its YAML frontmatter holds `name`, `model`, `tools`, `mcp_servers` and `skills`, and the Markdown below the frontmatter is the system prompt.

**Environment file.** `environments/<name>.yaml`, the sandbox definition. It is written only for a new sandbox. A project that reuses an environment skips the file, which would create a second environment, and supplies the existing `env_...` ID wherever an environment is named.

**Deployment file.** `deployments/<name>.md`, present only for scheduled agents. Its body is not a system prompt: it becomes the `user.message` that kicks off the run. For an Outcome kickoff, `initial_events` goes in the frontmatter and the body stays empty. A file uses one form or the other, never both.

**`ant apply`.** The command that syncs these files to the platform. It asks for confirmation and then creates the resources. Running the same command after an edit updates them.

**Lockfile.** `claude-lock.json`, the record of the created IDs. It lives beside the definition files and is committed with them when the project is a repository. If it is lost, the next `ant apply` creates duplicates.

**Lockfile key.** The path that the `ant apply` plan printed for a resource. An agent's ID is found at `resources["./agents/<name>.md"].id`.

**App config.** The application's own settings or environment variables. The agent ID, the environment ID and, for a scheduled agent, the deployment ID are copied there once, so the running application has no dependency on the lockfile.